Midway through the month, Priya, a freelance consultant who handles advertising for a language school, gets a message from her client. The school asks how its ads on X are doing, wants to move spending toward the evening courses, and would like to reach a different group of people.

She can take these requests to X Ads by Markifact, a plugin in the Claude marketplace for working with X Ads in Claude. Its listing says that Markifact's X Ads (Twitter Ads) MCP manages budgets, targeting and audiences, and pulls reports. A report answers the school's first question. Budget management covers the shift in spending, while targeting and audiences cover who the ads are aimed at.

Priya keeps the final say over the edits. According to the listing, "Every change waits for your approval," so the budget and targeting adjustments are held until she approves them.